# The agent helper in Claude Desktop on third-party (3P)

Claude Desktop on third-party (3P) runs chats, tasks, and Code sessions through a separate signed binary called the agent helper. The app launches the helper when a user works in the Claude tab or the Code tab. The helper is stored under the app's user-data directory, with one exception: the Windows offline installer keeps it inside the installed app package.

On macOS, the helper is at this path:

```
~/Library/Application Support/Claude-3p/claude-code/<version>/<build-id>/claude.app/Contents/MacOS/claude
```

A standard (non-3P) install on macOS has the same subpath, but under `~/Library/Application Support/Claude/`. With the standard Windows installer, the helper is Authenticode-signed with the publisher `Anthropic, PBC` and is found here:

```
%LOCALAPPDATA%\Claude-3p\claude-code\<version>\<build-id>\claude.exe
```

Both paths contain a `<build-id>` folder. Its name has 12 characters and differs from one build of the helper to the next, so a rule written for today's exact path does not match the next build.

This matters in organizations that run binary-authorization or EDR software, for example Santa, CrowdStrike Falcon, or Microsoft Defender ASR. When such a tool applies path-based deny rules, it may stop the helper from launching. The failure has a recognizable shape: Claude Desktop opens as usual and reads the managed configuration, yet chats, tasks, and Code sessions fail to start.

The remedy is to allowlist the helper by its signing identity rather than by its location on disk. A rule that trusts the signer keeps working through version updates, even though the folder names in the path change.